**Q: Approval prompts are slowing down my Claude Managed Agents prototype. Fine to hardcode `result: "allow"` in the Ruby loop for now?**

A: No. Answering `"allow"` to every paused tool call is never acceptable. The decision belongs in code that you write, a function that either asks a person or applies a rule of your own. Here it is called `approve`, and it isn't part of the SDK:

```ruby
client.beta.sessions.events.send_(
  session.id,
  events: [{
    type: "user.tool_confirmation",
    tool_use_id: event.id,
    result: approve(event) ? "allow" : "deny"
  }]
)
```

`event` is the tool-use event whose `evaluated_permission` is `:ask`. While you sit at the terminal, `approve` can show you `event.name` and wait for your choice. Once the run is unattended, the answer for a paused call should be `"deny"`.